"The AI-native SDLC playbook" is a guide from Anthropic, written by Louis Claxton and dated August 21, 2026. SDLC stands for software development lifecycle, the process that takes software from idea to production. The products listed for the guide are Claude Enterprise, Claude Code and Claude Tag. It walks through several best practices from Anthropic's Applied AI team for integrating Claude across each stage of the lifecycle, and it describes those practices as inspired by working with customers.